Coming from another language, a developer building a karaoke-night planner in Go looks for a big settings struct to fill in for the Claude client. She needs some settings everywhere and others on a single call, and she is about to invent her own configuration layer.

The Anthropic Go SDK follows the functional options pattern. Each function in the package `github.com/anthropics/anthropic-sdk-go/v2/option` returns a `RequestOption`, a closure that mutates a `RequestConfig`. The same kind of value works in two places. Given to `anthropic.NewClient(...)`, it configures the client. Appended after the other arguments of a method call, it configures that one request.

```go
client := anthropic.NewClient(
	option.WithHeader("X-Some-Header", "custom_header_info"), // every request
)

message, err := client.Messages.New(ctx, params,
	option.WithRequestTimeout(20*time.Second), // this request only
)
```

Here `ctx` is a context and `params` is an `anthropic.MessageNewParams` value. The timeout shown applies per retry.